**Q: My stock lives in a tool that the inventory-planner skill never mentions. It talks about Shopify, Square and NetSuite. What are my options?**

The inventory-planner skill in Anthropic's small-business plugin describes its named connectors as "the tested paths, not a wall." When you want a tool that isn't connected or listed, the skill tells Claude to offer `build-connector`, another skill in the plugin. `build-connector` checks the connector directory first and otherwise connects through Zapier; it never hand-builds against a raw API. Once the connection exists, your tool works like any other optional connector in inventory-planner, under the same approval gates, so purchase orders and vendor emails still wait for your explicit yes.